`x-amz-security-token` is the header that carries the AWS session token in Anthropic's curl example for List Sessions on Claude Platform on AWS. List Sessions is the beta Claude API endpoint `GET /v1/sessions`, which lists Managed Agents sessions. The header's value comes from the `AWS_SESSION_TOKEN` environment variable:

```bash
-H "x-amz-security-token: $AWS_SESSION_TOKEN"
```

It is sent alongside the `--aws-sigv4` and `--user` options that sign the request with AWS SigV4.